**Making budget overruns smaller**

How far a dynamic workflow run (beta) overshoots its session budget in self-hosted Claude Managed Agents depends on how many agents are working at that moment, since each one completes its current model request. Fewer concurrent agents means a smaller overrun. For each new run, the value to reduce is `workflows.max_live_threads_per_run`. For all of a session's runs, it is `workflows.max_live_threads`. Both are edited in the server's settings file, and the change then has to be applied.